**I minimized a pane in the Claude Desktop Code tab and assumed I could drag it anywhere, but it's stuck under the cards. What gives?**

A minimized pane has two possible homes, and only one is adjustable. When it lands in the session details panel, the cards beside the chat, it sits below those cards and can be neither moved nor resized. Hide the panel, for example with **Hide session rail** in the session's title bar, and the pane floats in a corner of the chat instead. Hover over the floating pane to reveal its header, then drag that header to send it to a different corner. To change its size, drag whichever of its corners is closest to the middle of the chat.